**Troubleshooting: `400` errors about the model on a Claude apps gateway**

Several different problems produce a `400` from the gateway, and the message text helps tell them apart.

**`API Error: 400 model claude-fable-5 is not in the operator's model allowlist`.** The developer used the `fable` alias, which resolves to `claude-fable-5` for gateway sign-ins. With `auto_include_builtin_models: false` in `gateway.yaml`, only models in the `models` block are exposed. Add a `claude-fable-5` entry to that list.

**`is not in the operator's model allowlist` for Opus 5.6 or Sonnet 5.6.** These models need explicit setup even when `auto_include_builtin_models` is on. Run Claude Code v2.1.354 or later on the gateway server and list the built-in ID, such as `claude-opus-5-6`, in `models` before older Opus or Sonnet entries. Then add it to any upstream's own list or policy `availableModels` list that leaves it out.

**A `400` for a model outside the developer's policy.** `availableModels` is the model allow-list in a `managed` policy. The gateway enforces it server-side at `/v1/messages`, so changing what the client sends does not get around it. An empty list denies every model. If the failure happens before the developer has picked anything, look at the starting model: the check covers it too, so sessions must start on a model the policy allows.

**`model is required`.** The request's `model` value is missing or empty. Gateways on v2.1.228 or later return this message.

**`model must be a string`.** The `model` value has some other type. This message requires gateway v2.1.221 or later.

The last two errors come from a malformed request, so the fix is in whatever builds the request.